**Why a Python package installs at an older version in Claude Science**

You ask Claude to install a Python package and get an earlier version than the newest one, or the install fails. A likely cause is the age of the release. Because a fresh release could have been hijacked, some Python installs in Claude Science (beta) pass over PyPI releases until they are seven days old. A release published three days ago, for example, falls inside that window and gets skipped by those installs.